Reference sequences for checking a PD-L1 binder screen are drawn in part from four public structures in the Binder Gauntlet sample (anthropics/life-sciences). A published de novo miniprotein that binds an unrelated human cytokine receptor, Neoleukin-2/15, comes from PDB 6DG6. For an affibody attached to an unrelated human receptor, the entry is 3MZW. The barnase–barstar pair is taken from 1BRS, and PD-L1 with the Fv of a second approved antibody is found in 5GRJ.